Windsor Crm is the connector included in Windsor.ai for CRM, a plugin in the Claude marketplace for reporting on and updating a customer relationship management (CRM) system from Claude. It connects to the address `mcp.windsor.ai`. On the plugin's listing, Windsor Crm is the first entry under the heading "What's included", where it carries the description "Connects to mcp.windsor.ai".